**My Python agent tasks are short. How do I get telemetry to the collector before they finish?**

Shorten all three export intervals. The Claude Code CLI that the Claude Agent SDK launches exports metrics every 60 seconds and traces and logs every 5 seconds by default, which a brief task can easily finish ahead of. Add these values to the environment that already holds your exporter configuration:

```python
OTEL_ENV = {
    # ... your exporter configuration ...
    "OTEL_METRIC_EXPORT_INTERVAL": "1000",
    "OTEL_LOGS_EXPORT_INTERVAL": "1000",
    "OTEL_TRACES_EXPORT_INTERVAL": "1000",
}
options = ClaudeAgentOptions(env=OTEL_ENV)
```

Data then reaches the collector while the task is still running. Watch the spelling: the metrics variable uses the singular `METRIC`. The TypeScript SDK takes the same three variables in `options.env`, with `...process.env` spread first.